**Block fields for `text`, `tool_use` and `tool_result`**

`text`, `tool_use` and `tool_result` are the block types in a Claude Enterprise Compliance API local session transcript.

- `text` carries `text` and `truncated`.
- `tool_use` carries `id`, `name`, `input` and `truncated`, and `input` is a JSON-encoded string, not an object.
- `tool_result` carries `tool_use_id`, `name`, `is_error`, a `content` array of `text` entries, and `truncated`.

MCP calls and results, along with most server tool calls and results, use the two tool shapes. Other block types become a `[<block type> content not shown]` placeholder.

```json
{
  "type": "tool_use",
  "id": "toolu_01AbCdEfGhIjKlMnOpQrSt",
  "name": "Read",
  "input": "{\"file_path\":\"tests/auth_test.py\"}",
  "truncated": false
}
```